**Why one directory of Claude Code Action has a public API to protect**

Part of the Claude Code Action codebase has a second life as a standalone package, so the CLAUDE.md of anthropics/claude-code-action warns against breaking its public API. Configuration reaches this code indirectly: `action.yml` sets environment variables prefixed with `INPUT_`, and the code takes its config from those variables rather than from the action inputs themselves. The standalone package is `@anthropic-ai/claude-code-base-action`, and inside the repository it is the `base-action/` directory.